Ingrid, a financial analyst, wants her claude.ai chats in Claude Desktop on third-party (3P), but connecting her account from the desktop app gets her nowhere. Her company's claude.ai organization uses customer-managed encryption keys.

Members of such an organization can't import with **Sign in to claude.ai**. A downloaded file may work instead, because some of these organizations can still export from claude.ai. If hers is one of them, Ingrid goes to **Settings > Privacy > Export data** on claude.ai and clicks **Export**. She then opens **Settings > Import & export** in Claude Desktop, clicks **Import…** and chooses the downloaded file in the wizard. The file route works only if her administrator hasn't set `allowedOrganizationUuids` under `claudeAiImport` in the managed configuration. That setting lists the claude.ai organizations users may import from, and it turns the file option off.